**Why does `evaluated_permission` appear twice on my `auto` events, and should I show `reason_code` in my UI?**

On Claude Managed Agents (beta) tool use events, `evaluation` describes the policy that produced the permission outcome. When its `type` is `"auto"` (the server evaluated the call), the nested `evaluated_permission.type` repeats the top-level `evaluated_permission`, so either one gives you the outcome. The nested object also has a `reason_code` when the outcome is `ask` or `deny`:

```json
{
  "evaluated_permission": "deny",
  "evaluation": {
    "type": "auto",
    "evaluated_permission": {"type": "deny", "reason_code": "high_risk"}
  }
}
```

Keep it out of the UI. A `reason_code` is meant for your client's branching logic and audit records, not as text for end users.